A lawyer on a manufacturer's in-house team has a question that needs three kinds of work: finding the statutes that apply, reading through the company's own agreements, and pulling it all together into an answer the business can use. She wonders whether a legal AI tool has to handle all of that in one pass.

GC AI, a platform built for in-house legal teams and powered by Claude, divides such work among specialized agents. Anthropic's customer case study on GC AI reports that its architecture now supports coordinated multi-agent workflows, in which each agent takes a different part of a task. The parts named are retrieving relevant statutes, analyzing documents, and synthesizing the findings into structured legal analysis. Her three jobs match those three parts, and in GC AI she would still review the output, check the reasoning, and confirm the legal sources before finalizing her advice.